**List Vaults on Claude Platform on AWS**

On Claude Platform on AWS, the beta List Vaults endpoint is reached at `https://aws-external-anthropic.$AWS_REGION.api.aws/v1/vaults`. The curl request is signed with AWS SigV4 through the `--aws-sigv4` and `--user` options. It also sends the session token in `x-amz-security-token`, the workspace ID in `anthropic-workspace-id`, and the version and beta headers.

```bash
curl https://aws-external-anthropic.$AWS_REGION.api.aws/v1/vaults \
    -H 'anthropic-version: 2026-10-21' \
    -H 'anthropic-beta: managed-agents-2026-04-01' \
    --aws-sigv4 "aws:amz:$AWS_REGION:aws-external-anthropic" \
    --user "$AWS_ACCESS_KEY_ID:$AWS_SECRET_ACCESS_KEY" \
    -H "x-amz-security-token: $AWS_SESSION_TOKEN" \
    -H "anthropic-workspace-id: $ANTHROPIC_AWS_WORKSPACE_ID"
```